Public exposure over HTTP is the condition that a Model Context Protocol (MCP) server has to meet before a Claude Messages API request can connect to it directly. Either SSE or Streamable HTTP works as the transport, and the address given in the `url` field has to begin with `https://`. A server that runs on a developer's own machine and talks over STDIO fails this condition and cannot be connected directly. These are limitations of the MCP connector, a beta feature.